Fallback credit is limited to the Messages API on Claude Platform. This beta (`fallback-credit-2026-07-01`) discounts the retry of a refused request on another model, but Managed Agents doesn't offer it, so a refused turn there needs different handling. Resumable Messages is a separate case. A request that uses it retries on another model with its resumption token, and that token yields the same credit.